**Deciding which skill test cases to work on next**

When revising an Agent Skill after a round of evals, put the effort into test cases that drew concrete complaints from the person who reviewed the outputs. That approach depends on how the comments were written. A note saying only "looks bad" gives nothing to act on, whereas "The chart is missing axis labels" identifies exactly what went wrong in the result. Reviewers should therefore aim for specific, actionable feedback on every test case that has a problem.